**I want tighter sandbox and permission behavior in Claude Code than my org's managed settings give me. Which of those keys can I tighten, and does it matter which file I use?**

The file matters. For the four keys below, Claude Code honors the stricter value over a managed one from two places: your user file `~/.claude/settings.json`, or the `--settings` command line flag.

- `permissions.denyInsteadOfPrompting`: `true` holds against a managed `false`. It needs v2.1.319 or later.
- `sandbox.network.strictAllowlist`: `true` holds against a managed `false`.
- `autoMode.classifyAllShell`: `true` holds against a managed `false`.
- `sandbox.filesystem.disabled`: the direction is reversed, so `false` holds against a managed `true`. It needs v2.1.359 or later.

The exception names only those two sources, and `--settings` lasts for a single session.